`runner.compact_before_next_turn()` in the Anthropic Python SDK tool runner (`compact-2026-09-04` beta) schedules a compaction and does not perform one immediately. The runner first lets the current turn finish, tool calls included; a turn paused with `pause_turn` is resumed and completed. It then requests a summary, replaces its message history with the compaction response the API returns, and continues. Two boundary cases apply. On the last turn of a run, the runner compacts and then stops. Called before iteration begins, the method makes the compaction the first request.